A developer writing a command-line chat tool in Java prints Claude's reply as it arrives. He wanted an ordinary for-each loop over the incoming events, so he wrote an adapter class around the SDK's streaming result just to make the loop compile.

That adapter is unnecessary on a recent Anthropic Java SDK. Version 3.3.0 (2026-10-23) made `StreamResponse`, the type that holds a streamed response, iterable. In Java, an iterable object can stand directly on the right side of an enhanced `for` statement, so he can loop over the `StreamResponse` itself and delete his wrapper.

The version number deserves a careful look, because 3.2.0 carries the same release date, 2026-10-23. The change belongs to 3.3.0, so his build file has to name 3.3.0 or later.